**A health app that accepts patient pictures**

Builders of a health app may find that Claude Sonnet 5.6 handles a general medical image, then wonder about adding MRI or CT uploads. Scans of that complexity fall outside what Claude is designed to interpret, and none of its replies should stand in for a professional's advice or diagnosis. Because the stakes are high, each interpretation needs careful review, and sensitive analysis or work requiring perfect precision needs a human overseeing it. Claude vision's healthcare applications limitation and its verification guidance set these terms.